Users of an astrophysics problem-solving agent on Claude Opus 5.5 want answers sooner. One lever is telling the model that time counts: append "Time matters here: do not spend time that can be avoided, and the earlier a correct result is obtained, the better." to the task, and add an elapsed-time clock such as `[elapsed 252s]` to the newest `user` message before every request.

For hard physics, Anthropic measured a small payoff. On an internal set of 70 research-level problems, adapted from CritPt and not comparable with published scores, a single agent at `medium` effort took 7% less time and cost 4% less on the typical problem. Its score fell 3.0 points out of 100 (95% interval 0.4 to 5.6 lower). A team, meaning a lead agent able to start helpers, showed no clear score change, and its typical time moved 3% or less.